**Q: Does setting `betas` on `anthropic_beta_agent` replace the Managed Agents beta header? I assume I need to list `managed-agents-2026-04-01` myself.**

No on both counts. On the `anthropic_beta_agent` data source in the Anthropic Terraform provider, `betas` is an optional List of String whose values go into the `anthropic-beta` header. They are added on top of two things: `managed-agents-2026-04-01`, which is always sent, and whatever `betas` you configured on the provider itself. Nothing is replaced, so you never have to list the Managed Agents value. Set the data source's `betas` only when this particular read of a Claude Managed Agents agent needs extra header values.

```hcl
data "anthropic_beta_agent" "example" {
  agent_id = var.agent_id
  betas    = var.extra_betas
}
```